**Q: Why Python for the prompts in the claude-cookbooks RAG end-to-end eval?**

Because of code reuse. Promptfoo, the tool that runs the evaluation, can import prompts in many different formats, including prompt functions. Anthropic's Retrieval Augmented Generation (RAG) cookbook writes its end-to-end prompt functions in Python so that they can reuse the `VectorDB` class, which the cookbook describes as necessary for RAG. That class is defined in `vectordb.py`. With `VectorDB` available, each function returns its prompt, and Promptfoo then makes the API call and stores the result.